**Getting only the announcements about MCP in Claude.ai**

For low-noise updates on how Claude.ai integrates the Model Context Protocol (MCP), a user can subscribe to announcements alone. The **Subscribe** button is clicked from within a message, and any message listed under the Announcements category works for this. That category is found in the Discussions area of the GitHub repository anthropics/claude-ai-mcp, so opening Discussions is the first step.